A credit analyst inherits a colleague's bond portfolio and suspects that it leans heavily on one industry and on lower-rated issuers. A list of identifiers tells her nothing about the mix.

The third step of the `/review-fi-portfolio` command describes each holding and then groups them. The command comes from the LSEG Financial Analytics Plugin, a partner-built plugin in Anthropic's GitHub repository anthropics/financial-services. It tells Claude to call `yieldbook_bond_reference`, a YieldBook analytics tool, for each bond and to extract seven items: security type, sector, ratings, coupon type, call features, issuer and country.

The command then has Claude build composition breakdowns along four lines: by sector, rating, maturity bucket and currency. The sector and rating breakdowns show the analyst how the portfolio is spread across industries and credit grades.